A cloud engineer named Sasha had pointed Claude Code's Sonnet traffic at a particular region on Google Cloud's Agent Platform. After updating, Sasha finds requests going to a different region even though the environment file hasn't changed.

The cause is a change in Claude Code 2.1.332. On Agent Platform, `sonnet` requests and background requests now read this variable:

```
VERTEX_REGION_CLAUDE_5_5_SONNET
```

Sasha's file sets only the `4_5` variable. With only that one set, these requests go to `CLOUD_ML_REGION` or `us-east5`. The same release changed the `sonnet` alias on Agent Platform to Sonnet 5.5.

To choose the region again, Sasha sets `VERTEX_REGION_CLAUDE_5_5_SONNET` to the region that should serve `sonnet` and background requests.